Sunita is an embedded engineer who rarely touches web APIs. Her Rust lab assistant will reach Claude over plain HTTP, and she needs three values: which address to call, which API version to state, and how long to wait.

The Rust version of the Model Context Protocol (MCP) tutorial "Build an MCP client" (docs version 2026-07-28) calls the Anthropic Messages API directly with `reqwest` and defines all three:

```rust
use std::time::Duration;

const ANTHROPIC_API_BASE: &str = "https://api.anthropic.com";
const ANTHROPIC_VERSION: &str = "2023-06-01";
const REQUEST_TIMEOUT: Duration = Duration::from_secs(120);
```

The base URL is `https://api.anthropic.com` and the API version is `2023-06-01`. The 120-second timeout applies to each request sent to the Messages API, not to a whole query. The client sets it when building its HTTP client, with `reqwest::Client::builder().timeout(REQUEST_TIMEOUT)`.